Michael Carpenter, the Twilio Director of Product who built the Feature Factory development system with Claude Code, holds that when the AI isn't doing what you want, the answer is almost always "communicate better," not "build more." He gave two examples from the project. Headless sessions, which run with no human in the loop, were wasting money on infrastructure validation, and a different prompt fixed that. Chaos validation needed scope gating, and the fix was one sentence in the architect prompt.